A reviewer at a community radio network opens a playlist-scheduling folder written for Claude by a longtime colleague. She reads the main instruction file, sees nothing odd, and leaves three linked documents and a script unopened.

Two things are missing from that review of an Agent Skill. First, the author being an employee changes nothing: the eight-step enterprise review checklist is to be completed before deploying any Skill, whether it comes from a third party or an internal contributor. Second, step one asks for all of the directory's content to be read:

* `SKILL.md`
* every referenced markdown file
* any bundled scripts or resources

The remaining seven steps cover script behavior, adversarial instructions, network calls, hardcoded credentials, the tools and commands Claude is told to run, redirect destinations, and data exfiltration patterns.